Debugging a meeting-notes bot late one evening, a developer wants two answers from disk: which workspace the bot is pointed at, and when its current Anthropic token runs out. He opens one settings file and finds only the first.

The bot uses a profile, a named configuration read by the Claude SDK and the `ant` CLI, and a profile keeps these details in separate files.

`<config_dir>/configs/<profile>.json` is the non-secret config file. It contains `version`, the `authentication` block, `organization_id`, `workspace_id`, and `base_url`, so the workspace question is answered there.

`<config_dir>/credentials/<profile>.json` is the secret credentials file. It contains `version`, the cached `access_token`, and `expires_at`, plus a `refresh_token` for interactive sign-in. The expiry is in `expires_at`. Because the token sits beside it, he reads the value locally and does not paste that file into the bug ticket.